**Waiting for the finished version, or starting now**

The product manager of a dog-training advice app hears that a new Claude capability exists but has not fully launched. She asks her developer whether the team has to wait before finding out how it suits their TypeScript service.

They can begin earlier. The Claude API offers beta features before general release in order to collect early feedback and test new functionality, and a trial by her team is that kind of use. The Features overview shows the availability of all of Claude's capabilities and tools, so the developer checks the feature's status there. In the Anthropic TypeScript SDK, most beta API features are reached through the client's `beta` property. To enable one on a message, he calls `client.beta.messages.create()` and adds the feature's beta header to `betas`, for example `betas: ["context-management-2025-06-27"]` for context editing.